**Q: We consume the Claude API through Microsoft Foundry. Does Anthropic's BAA apply, and does it matter who hosts the deployment?**

It applies, and the host doesn't change the answer. The Claude API through Microsoft Foundry is eligible under Anthropic's Business Associate Agreement (BAA) with the HIPAA configuration enabled, whether it is Anthropic-hosted or Microsoft-hosted. Foundry doesn't offer every feature, though. The Compliance API, for example, is not available there, even though it is BAA-eligible on Anthropic's first-party Claude Platform API. Eligibility is also specific to the Claude API: running Claude Code through Microsoft Foundry is available but not covered under the BAA.